**Q: How many times do I run the infra deploy for a fresh fork of riv2025-long-horizon-coding-agent-demo, and when does the execution role get made?**

Twice, with the role created in between. The checklist for new forks in LEARNINGS.md of Anthropic's archived repository anthropics/riv2025-long-horizon-coding-agent-demo deploys the infrastructure in two passes. The first pass runs with an empty role name:

```bash
make deploy-infra AGENTCORE_ROLE_NAME=""
```

After that, the deployer manually creates the AgentCore execution role, the IAM role for the Bedrock AgentCore runtime, with a Bedrock trust policy. The second pass then runs without the override:

```bash
make deploy-infra
```